An engineer at a wealth firm wants to add one extra line to an agent's instructions for her deployment without copying the whole prompt file. She opens an `agent.yaml` manifest among the managed-agent templates in Anthropic's anthropics/financial-services repository.

These manifests use the real `POST /v1/agents` field names of the Claude Managed Agents API, plus a few conveniences that the deploy script, `deploy-managed-agent.sh`, resolves. Two concern the system prompt:

```yaml
system: {file: ../../plugins/agent-plugins/<slug>/agents/<slug>.md, append: "..."}
```

```yaml
system: {text: "..."}
```

The first resolves to `system: "<inlined contents + append>"`: the file's contents are inlined and the appended text is added. The second resolves to `system: "<text>"`, a plain string. She keeps the `file` reference, which points at the plugin's canonical prompt, and puts her extra line in `append`.